Low effort missed the bar, medium missed it, and so did every remaining notch. A developer migrating a chemistry-synthesis planner on the Claude API has tested the strongest tier in her grid at each effort level, and none reached the quality floor she registered before round 1. She is considering trying smaller models next.

In the staircase walk over model tier × effort, the top row doubles as a regime test, and this result is its verdict. When the whole top row fails the floor, the eval sits at or above the models' capability frontier. The walk presumes that lower tiers fail at any effort where a higher tier failed, so it offers no cheaper passing cell below.

Upgrading this planner is a quality story and no longer a cost story. She should stop searching for savings and report that conclusion to her team.